**`CLAUDE_AX_SCREEN_READER`**

`CLAUDE_AX_SCREEN_READER` is an environment variable that Claude Code uses to enable its screen reader mode. Setting it to `1` turns the mode on for every session in a terminal. Screen reader mode makes the CLI's output plain, sequential text with labels and cues, and it requires Claude Code version 2.1.181 or later.

```
CLAUDE_AX_SCREEN_READER=1
```